Hannah organizes conferences and writes small Python scripts to draft session schedules. She wants the model to work through speaker conflicts carefully, and she wants to read how it arrived at an ordering before she trusts it.

Extended thinking on Claude Sonnet 5.5, through the Messages API, does both. Three pieces of the request matter. `"type": "adaptive"` lets the model decide how much to reason. `"display": "summarized"` returns a readable summary of that reasoning; on Claude Sonnet 5.5 the display default is `"omitted"`, which returns thinking blocks with empty text. `output_config` sets the effort level, meaning how hard Claude thinks. The Python SDK request looks like this:

```python
import anthropic

client = anthropic.Anthropic()
messages = [{"role": "user", "content": "Schedule these five talks: ..."}]
response = client.messages.create(
    model="claude-sonnet-5-5",
    max_tokens=16000,
    thinking={"type": "adaptive", "display": "summarized"},
    output_config={"effort": "high"},
    messages=messages,
)
```

She is billed for the full thinking as output tokens, not only for the summary.